At month end, a bookkeeper named Priya gets three requests about her employer, a skincare brand that sells to salons through Shopify and tracks rep pay in Velocity. One salesperson wants to see what she earned. A manager is asking about the payout on a single large sale. The owner wants everything from the first to the last day of the month.

The Velocity for Shopify plugin for Claude supports a lookup for each request, because its marketplace listing says that it can find commissions by rep, by order or by date range. For the salesperson, Priya looks up commissions by rep. For the manager, she looks them up by order. For the owner, she uses a date range covering the month. The commissions come from Velocity, which the listing describes as a Shopify app that calculates commission on every order.